An escape room company splits its Rust tool into modules, and the new module that asks Claude for many puzzle hints in one go needs its types brought into scope. The module uses the Message Batches API through the Anthropic Rust SDK: it builds requests, waits for the batch to end and reads the results.

Two `use` statements name the types for that work:

```rust
use anthropic::types::messages::StopReason;
use anthropic::types::messages::batches::{
    BatchCreateRequest, BatchCreateRequestParams, MessageBatchProcessingStatus, MessageBatchResult,
};
```

The paths differ. `StopReason` sits in `anthropic::types::messages`, while the four batch types sit one level down in `batches`. `BatchCreateRequestParams` holds the model, messages and token limit, and `BatchCreateRequest` pairs those with a `custom_id`. `MessageBatchProcessingStatus` supplies `Ended` for the polling check. `MessageBatchResult` is matched for each result, and `StopReason::EndTurn` is checked on the messages that succeeded.